**Glossary: reading the verb in an `aws-external-anthropic` action name**

Claude Platform on AWS controls access through AWS IAM actions named in `VerbNoun` form under the prefix `aws-external-anthropic`. The verb decides which wildcards match an action, so a policy author needs to know what each one covers.

**Archive** and **Delete.** These are two separate verbs. For environments, `ArchiveEnvironment` authorizes `POST /v1/environments/{id}/archive` and `DeleteEnvironment` authorizes `DELETE /v1/environments/{id}`. A deny on `aws-external-anthropic:Delete*` stops only the second. Closing every write route under `/v1/environments` takes five names: those two, `CreateEnvironment`, `UpdateEnvironment` and `ProcessEnvironmentWork`.

**Update.** This verb can reach further than the parent object. `UpdateVault` authorizes changes to a vault and also every write to a single credential stored in it, whether the call creates, updates, archives or deletes that credential. Denying `Create*`, `Delete*` or `Archive*` therefore still allows creating, deleting and archiving credentials.

**Process.** `ProcessEnvironmentWork` lets a self-hosted sandbox worker handle the work items of an environment. It covers `GET /v1/environments/{id}/work/poll`, `POST /v1/environments/{id}/work/{work_id}` for results, and the `POST` routes ending in `/ack`, `/heartbeat` and `/stop` below a work item. None of `Create*`, `Update*`, `Delete*` or `Archive*` matches it, and a policy that should block it must spell out its name.

**Rotate.** `RotateWebhookSecret` authorizes `POST /v1/webhooks/{id}/regenerate_signing_secret`, which regenerates a webhook's signing secret. It sits outside `Create*`, `Update*` and `Delete*`, so a principal denied only those three patterns can still rotate a secret if another statement allows the action.